# Five mistaken beliefs about customer-managed encryption keys

With customer-managed encryption keys (CMEK), your key in your cloud's key management service (KMS) wraps the data keys that Anthropic uses to encrypt stored data. These assumptions about it are wrong.

**"Anthropic imports my key."** It does not. The key never leaves your KMS, and Anthropic keeps no copy. Only data keys pass between Anthropic and your cloud, and your stored data stays at Anthropic without ever going to the KMS.

**"Turning on CMEK re-encrypts what we already have."** Protection starts with data written after the key takes effect. Earlier chats, files and sessions remain under Anthropic's key and are not re-encrypted.

**"The Compliance API Activity Feed shows every use of my key."** The feed reports changes to your CMEK configuration. Key operations are absent from it; your cloud's audit log is the place that can record them.

**"The key has to be in the US."** On Claude Platform and Claude Enterprise, Anthropic runs all encryption operations in US regions, but the key itself may be outside the US. The trade-off is some added latency.

**"On Claude Enterprise, each department can have its own key."** A Claude Enterprise key covers the whole organization, and the organization is limited to one key.